Messages sent last month and messages sent after today's enrollment stand on different footing. Human views of content that reaches the Claude API on or after the enrollment date are covered. Views of content written earlier might generate events and might not, since Anthropic gives no guarantee of retroactive coverage. An organization should therefore treat enrollment as the start of reliable coverage when it reads the human-access records that Access Transparency places in the Compliance API Activity Feed.